# Decision guide: what to do after Claude has redlined a contract

Once Claude has produced a redline (a contract marked with proposed deletions and insertions), the next step depends on what you need.

**You need to see all the changes at once.** Ask Claude for a comparison table. Each item should show the other party's original term, your requested change, and the business impact. Have Claude organize the table by priority, so that it shows where to push hardest and where you can be flexible.

**You need to open the conversation with the vendor.** Ask Claude to convert the marked-up contract into a negotiation strategy. One useful form is an email that is collaborative in tone but clear about your requirements. Request that it rank the edits by importance, give the reason behind each one, and offer compromise language on the points where you have room to move.

**You expect to review more contracts.** Use Projects. This Claude feature lets you upload relevant context and set instructions that Claude follows in each chat within the project. Add your contract standards, deal-breakers, and review criteria one time, and Claude remembers them for every later contract review in that project, so you don't have to explain them again.

| Need | Ask for or set up |
|---|---|
| One view of every proposed change | Comparison table ordered by priority |
| A way to present the edits to the vendor | Negotiation email with reasons and compromises |
| The same standards on each new contract | A Project holding your criteria |

Projects are not limited to contracts. They suit any recurring workflow in which Claude should apply consistent standards, follow specific approaches, or remember important context.